**The brand audit prompt in Claude Cowork**

A brand audit prompt in Claude Cowork names the reference files, lists what to flag, asks for grouping by violation type, and requests a count of the assets that passed. An example for Claude Opus 5.5:

```
Audit every PNG and JPG in this folder against brand-meridian-2025-q2.pdf and legal-required-copy.txt.

Flag:
- the old 2024 logo
- off-brand hex codes (#0052B3 instead of #004B9F, #D4AF37 instead of #C9A961)
- missing or undersized legal copy

Group by violation type. For each one give me filename, issue, guideline value, asset value, and confidence. End with how many assets passed all checks.
```